# Reference table: is this redirect URI allowed when I publish?

Publishing a Linked billing app (part of Claude Platform OAuth, a beta service) can require you to prove with a DNS TXT record that you control the app's domain. That domain is the hostname of the app's homepage with any leading `www.` removed. A proven domain covers itself and its subdomains, and it stays proven.

The table assumes that the organization hasn't proven any domain yet.

| Homepage | App's domain | Redirect URI host | Allowed? |
| --- | --- | --- | --- |
| `https://www.example.com` | `example.com` | `example.com` | Yes, same domain |
| `https://example.com` | `example.com` | `auth.example.com` | Yes, a subdomain |
| `https://app.example.com` | `app.example.com` | `auth.example.com` | No, a sibling |
| `https://example.com` | `example.com` | `example.org` | No, another domain |
| Any | Any | `localhost`, `127.0.0.1`, or `[::1]` | Yes, local |

For the sibling row, moving the homepage up to `example.com` covers both `app.example.com` and `auth.example.com`. Local redirect URIs never need to be on the homepage's domain.

## Two ways a "No" becomes a "Yes"

1. **Earlier proofs cover everything.** When domains that your organization has already proven cover the homepage and every non-local redirect URI, publishing skips the **Prove your domain** step. The redirect URIs can then sit outside the homepage's domain.
2. **The app is already live.** After you change a live app's homepage or a redirect URI, redirect URIs can be on other domains, as long as your organization proves each one. That change sends the app to Anthropic's review.

None of this applies to an organization with invoiced billing, where Anthropic invoices API usage instead of selling prepaid credits. Such an organization proves no domain, and the redirect URI rule doesn't apply to it.